**Keeping a nightly job alive after its author moves on**

A nightly job that authenticates as the engineer who wrote it fails once that engineer leaves the organization, because a key acting as a person ends with their membership. That kind of key is a personal key. A key acting as a service account, with the service account's permissions, instead stops working when the account is archived, and it is called a service account key. The Claude Console added both types on August 27, 2026, while continuing to support workspace API keys as a legacy option.